`${CLAUDE_PLUGIN_ROOT}/providers/` is the directory that the /alts-brief skill in Anthropic's Claude for Financial Advisors plugin tells Claude to list when an advisor asks to see what lies behind a citation that a platform read returned. If it holds a folder named for that platform, Claude reads every file in it and follows what it says about showing a cited source. With no such folder, or nothing in it on that subject, Claude says it can't open the cited material from there and gives the citation and link as the brief carries them.